Agents at a genealogy service build up research notes over many sessions, and the operator doesn't want a key change to cost any of them. The service runs self-hosted Claude Managed Agents 0.15.0 on Kubernetes and has to replace the sample server API key before upgrading.

Sandboxes need time to save their memory store files. The operator first stops all clients and any workers the team runs itself, then waits 1 minute longer than the sandbox idle limit.

| Platform | Idle setting | Default wait |
| --- | --- | --- |
| Kubernetes | `sandbox.idleTimeout` | 6 minutes (31 on 0.15.0 or earlier) |
| Docker Compose | `CMA_SANDBOX_MAX_IDLE` in the running release's `.env` | 2 minutes |

With default settings on 0.15.0, this cluster needs 31 minutes. A team that changed the idle limit adds 1 minute to its own value.